Enterprise-managed auth is an authorization and authentication model for connectors in Claude, offered on the Team and Enterprise plans. Under it, an admin authorizes a connector a single time for the entire organization. Team members then inherit access automatically the first time they log in. It replaces the arrangement in which every person has to authenticate each connector individually, because admins provision connector access centrally.